**Q: Once Claude hands me the emails from Anthropic's Marketing plugin, what follow-up help is it meant to offer?**

The plugin's `email-sequence` skill tells Claude to close by asking "Would you like me to:" and listing five options. Claude offers to revise the copy or tone of any specific email, add a branching path for a specific scenario, or create a variation of the sequence for a different audience segment. It also offers to draft the A/B test variants for the subject lines. The fifth option is to build a companion sequence, and the skill's example is a post-purchase follow-up after a lead nurture sequence converts.